**I'm fairly new to Claude extensions and a colleague mentioned Lumin. If I added it, what would I actually be able to do?**

The Lumin extension for Claude covers five kinds of task. You can access user profiles and browse workspaces. You can manage signature requests, which the Claude marketplace listing describes as running "from start to finish": sending a request, retrieving it, or canceling it. You can also upload documents on demand, and you can convert Markdown into PDFs. A developer could, for example, use one extension both to turn Markdown text into a PDF and to send out a signature request.